**The connect token Secret gets a timestamped name on Helm. Should I timestamp the setup token Secret for our Claude Enterprise MCP tunnel the same way?**

No. The setup token's Secret is always called `tunnel-setup`, so you delete any existing one and create it again, pasting the token at the prompt:

```bash
kubectl -n mcp-tunnel delete secret tunnel-setup --ignore-not-found
(
  printf 'Setup token: '; read -rs TOKEN; echo
  [ -n "$TOKEN" ] && printf %s "$TOKEN" |
    kubectl -n mcp-tunnel create secret generic tunnel-setup \
      --from-file=setup-token=/dev/stdin
)
```

Success prints `secret/tunnel-setup created`. When correcting a wrong tunnel ID, this step applies if setup created the CA, and the token comes from an Owner of the correct tunnel. Swap in your install name if it isn't `mcp-tunnel`.